**Q: Does Anthropic have anything like Ramp's Inspect?**

Boris Cherny, the creator of Claude Code at Anthropic, pointed to Claude Tag. During his Office Hours interview with Ramp's Rahul Sengottuvelu and Austin Ray, Cherny heard about Ramp's internal agents and said Anthropic has "a bunch of really similar tools internally." He then said Claude Tag "sounds pretty similar to Inspect in a lot of ways," Inspect being Ramp's internal background agent.

Cherny named three traits of Claude Tag in that comparison: it is multiplayer, it is proactive, and it is in Slack. He also said it has taken over a lot of special-purpose bots, and he asked whether Ramp was seeing the same thing.